Strict tool use is a non-beta feature in the Claude API Java SDK. Its key Java types are `Tool` and the nested `Tool.InputSchema`. Requests that use it are sent with `client.messages()`, the non-beta path, whose request and response types, including `MessageCreateParams`, come from the package `com.anthropic.models.messages`.